**I'm skeptical when organizations say a product is "worker-governed." At NDWA, do workers really have a say in Ask Aya, or is it a feedback form?**

Going by Anthropic's case study, they do have a structural say. The National Domestic Workers Alliance (NDWA) runs elected leadership councils for its three main sectors: nannies, cleaners, and home care workers. An AI working group also meets monthly with the product team to weigh in on design decisions and content accuracy. Workers picked the name and logo for Ask Aya, NDWA's Claude-based support tool, and helped design and vet it through the same board and council structures the organization uses for policy work. President Ai-jen Poo said her bosses are all domestic workers elected from NDWA's affiliates, and stated, "If they say no AI, it's no AI."